A contractor building an inventory script for a large consultancy needs all 250 of the client's bot accounts in Claude. He tried `page=2` and `page=3`, counting up as he would on a website.

List Service Accounts (`GET /v1/organizations/service_accounts`), in the Claude API's beta organization API, paginates with a cursor, not page numbers. Each response includes `next_page`, an opaque value that marks where the next batch starts. He passes it unchanged as the optional string query parameter `page`:

```bash
curl "https://api.anthropic.com/v1/organizations/service_accounts?limit=100&page=$NEXT_PAGE" \
    -H 'anthropic-version: 2026-10-21' \
    -H "Authorization: Bearer $ORG_ADMIN_TOKEN"
```

`$NEXT_PAGE` is the previous response's `next_page`. The script omits `page` on its first request and stops when `next_page` is null, which means no more results remain. `$ORG_ADMIN_TOKEN` must be an OAuth access token with the `org:admin` scope, because Admin API keys are not accepted.